To see where reviews slow its own engineers down, Anthropic draws on its own pull requests. The company said in October 2026 that it runs the same review feature it offers to Claude Team and Enterprise organizations on pull requests at Anthropic, and that doing so reveals those slowdowns. That feature is Code Review, part of Claude Code.